What exactly goes on the command line? A developer at a dental-supply ordering chatbot has Anthropic's bucket template from the Claude Console but lost the command that came with it.

The Enterprise Frontier Safeguards (EFS) storage template deploys as one CloudFormation stack:

```bash
aws cloudformation deploy --stack-name anthropic-storage-<RoleDigest value> \
  --region us-east-1 --template-file <this file> \
  --capabilities CAPABILITY_NAMED_IAM \
  --parameter-overrides OrganizationId=... BucketName=... RoleDigest=...
```

The dots stand for the Anthropic organization id, a new bucket name and the `RoleDigest`, the 20-character value that makes this stack's role names its own. When the bucket serves one customer of a company, `UserProfileId=<user profile ID>` goes at the end.

The region is us-east-1 unless the Console shows another; then that one belongs in `--region`, because a bucket outside the region entered in the Console fails "Test setup". The Console's own command has these values filled in and may add options.